**We don't call Claude at all on some days. Will those dates be missing from the cost report, so that I have to fill the gaps in my chart myself?**

They won't be missing. The Claude API's legacy `GET /v1/organizations/cost_report` endpoint returns a `BetaCostReport` object, and its `data` array has one time bucket for every `bucket_width` interval, which is one day. A day without costs still appears, with an empty `results` list. Buckets are ordered oldest first.

Each bucket states its own range in RFC 3339 format: `starting_at` is inclusive and `ending_at` is exclusive. A day with no spending would look like this:

```json
{
  "ending_at": "2025-08-02T00:00:00Z",
  "results": [],
  "starting_at": "2025-08-01T00:00:00Z"
}
```